Generator-verifier loops, in which a verifier agent returns feedback for a generator agent to act on, can stall. If the generator can't address the verifier's feedback, the system oscillates without converging. Anthropic says that a maximum iteration limit paired with a fallback strategy prevents this from becoming an infinite loop. The fallbacks it mentions are escalating to a human and returning the best attempt with caveats.